The maintainer of a Claude-powered code-review bot added a total time limit to each test case. He assumed that once the limit was hit, the request to Claude was finished and gone.

That assumption goes too far. In an eval runner for a Claude app, a per-case wall-clock ceiling (a hard limit on total case time) accomplishes two things when it fires. It reclaims the concurrency slot so that another case can start, and it stops further retries of the stuck case. It cannot abort the underlying request, so the timed-out call may keep running in the background.

His runner should still fail the case and record it as a timeout. He just shouldn't read that record as proof that the call itself has ended.